A shipping-container rental firm's only developer is about to build a small web page so the office manager can glance at how staff are taking to Claude Enterprise. A colleague suggests extending it later to list exactly what each person did and what their conversations contained.

The first goal needs no code. The Analytics dashboard in claude.ai, at https://claude.ai/analytics/activity, shows engagement and adoption data in the product. The Claude Enterprise Analytics API is for retrieving such data programmatically, for example to load it into another system.

The colleague's idea belongs to a different API. Individual user actions, raw activity events, and conversation content are governance and auditing use cases, and the Compliance API is the right choice for them. Neither the Claude Code Analytics API nor the Claude Enterprise Analytics API is the tool for that job.